**Q: Experienced with the Messages API, less so with batches. When a Claude Message Batch shares a cached document, what stays fixed and what differs per request?**

Anthropic's Python example varies two things: the `custom_id`, which labels the request, and the user question inside `messages`. Everything else repeats unchanged through the whole batch: the model `claude-opus-5-6`, `max_tokens=16000`, and the `system` blocks, one of which is marked for prompt caching.

```python
shared_system = [
    {"type": "text", "text": "You are a literary analyst."},
    {"type": "text", "text": large_document_text,
     "cache_control": {"type": "ephemeral"}},
]

message_batch = client.messages.batches.create(
    requests=[
        Request(
            custom_id=f"analysis-{i}",  # differs
            params=MessageCreateParamsNonStreaming(
                model="claude-opus-5-6",
                max_tokens=16000,
                system=shared_system,
                messages=[{"role": "user", "content": question}],  # differs
            ),
        )
        for i, question in enumerate(questions)
    ]
)
```

With three questions, you get `analysis-0`, `analysis-1` and `analysis-2`, all carrying the same document.